Halfway through a quote for a client, the maker of a museum audio-guide script generator hits a Claude API pricing question that the published rates and frequently asked questions leave open for her. She considers guessing, or polling a developer forum.

Anthropic has an address for this: additional questions about Claude API pricing go to support@anthropic.com. She can write there and describe what she needs to know.

Some nearby needs have their own destinations. The most current prices are listed at claude.com/pricing. Buying credits and managing payment methods happen on the Billing page of the Claude Console (`platform.claude.com/spending/billing`). Enterprise pricing options, such as volume discounts, custom rate limits or custom terms, are discussed with sales@anthropic.com, and a trial for enterprise evaluation is requested through claude.com/contact-sales.